A Safety Case file, stored at `review-cases/<id>.json` in an Amazon S3 Case bucket for Enterprise Frontier Safeguards (beta), carries Anthropic's request that your team investigate messages. Don't move it or edit it, and don't delete it while its `status.type` is `open`. Anthropic updates the file in place, for example when the case closes. If it can't find a valid file at that point, it doesn't write a closed one.